The Claude Enterprise rollout sequence has six steps in a recommended order:

1. Structure
2. Access
3. Governance
4. Spend
5. Visibility on
6. Go-live by group

Every step in the plan gets an owner and a start date. Structure leads because the later decisions attach their settings to the groups it defines. Visibility is switched on ahead of go-live, and go-live itself proceeds group by group.